**Claude only gets the extracted text of a PDF, right?**

*I assumed the API runs a text extractor and discards the layout before the model sees anything.*

Text extraction is half of the process. For a PDF sent to the Claude API in a `document` content block, the system turns every page into an image, and it also extracts each page's text and supplies it alongside that page's image. The model, for example `claude-opus-5-6`, therefore receives the document as text and images combined, and it analyzes both. All active Claude models support this PDF processing.

Because the feature relies on Claude's vision capabilities, the limitations and considerations that apply to other vision tasks apply to PDFs as well.